A cleanup script at a climbing-gym chain loops over each stored version of a file and removes it by ID. Its author plans to aim it at a few stragglers in an Amazon S3 bucket that the chain's internal Claude assistant has stopped using.

That is the wrong kind of delete. The bucket is customer-owned storage for Enterprise Frontier Safeguards (EFS, in beta) on Claude Platform, and `slab/` and `media/` must be empty before the storage destination is deleted. The author should proceed in this order:

- Wait until a few days after the retention period ends for the last data sent. Deleting sooner loses data without warning.
- Delete whatever objects remain, without a version ID.
- Allow at least 3 days after each delete for the lifecycle rules to clear old versions and delete markers, since both count as contents.